**Q: I've written plenty of WebSocket clients. My understanding is that Zoom RTMS can be consumed either through an SDK or by handling the sockets myself. Is that right, and which one is recommended?**

That's right. The Zoom plugin in Anthropic's knowledge-work-plugins repository lays out exactly those two approaches in its use case for Zoom RTMS (Realtime Media Streams). The first is the SDK, published as `@zoom/rtms`, which the plugin marks as best for most use cases. The second is a manual WebSocket implementation, which it marks as best for full protocol control. So the SDK is the usual choice, and the manual route suits you if you want control over the protocol itself.